A Ruby developer at a concert-ticketing site is translating a colleague's Python snippet that defines a saved assistant. Teammates will repeat the exercise in PHP, Java, C# and Go, so she wants the spelling differences written down once.

The resource is an agent in Claude Managed Agents (beta), and its field names vary by SDK language. In Ruby, the system prompt field `system` is written `system_`, with a trailing underscore. C# and Go capitalize field names: `Name`, `Model`, `System`, `Tools`, `Skills`, `Multiagent`, `Description`, `Metadata` and `Effort`.

The field listing MCP servers, which provide standardized third-party capabilities, varies the most:

| SDK | Spelling of `mcp_servers` |
| --- | --- |
| Java, PHP | `mcpServers` |
| C# | `McpServers` |
| Go | `MCPServers` |

C# and Go agree on the other names but differ here, in the capitalization of the "MCP" prefix.